**Once I grant verification access to link our cloud account, is Anthropic in there permanently?**

No, you can remove that access later. Granting verification access is one of the steps in linking an AWS account, Google Cloud project, or Azure subscription to your Anthropic organization, which lets the programs you're approved for apply there.

What Anthropic gets is read access to your cloud. That access differs by cloud provider, so review it separately for each cloud you link. The link itself follows a different rule: only Anthropic can unlink an account or move it to another organization.